A computer science student is writing his first C++ video client for a capstone project, using the Zoom Video SDK for Windows. He wrote a class to receive session events, filled in the three events he cared about, and the compiler refused to create an object from it: "Cannot instantiate abstract class".

His class derives from `IZoomVideoSDKDelegate`, the SDK's callback interface, and the error appears when not all of its delegate methods are implemented. The troubleshooting guide in the partner-built Zoom plugin (anthropics/knowledge-work-plugins) says to implement all 80+ methods. The guide's example gives them empty override bodies:

```cpp
class MyDelegate : public IZoomVideoSDKDelegate {
    void onSessionJoin() override { }
    void onSessionLeave() override { }
    void onError(ZoomVideoSDKErrors, int) override { }
    // ... all 80+ methods
};
```

Three methods are not enough, so he has to add an override for each remaining one.